Most of an OpenAI-style tool loop survives the move to Claude through the OpenAI SDK compatibility layer. Assistant turns can carry `tool_calls` or `function_call`, tool messages can include `tool_call_id`, and `parallel_tool_calls` works fully. The step that can break is compelling the model to call something. Some Claude models answer with a 400 error when a request demands a call through `"required"` or by naming a function, so on those models set `tool_choice` to `"auto"`.